**Q: Why does barstar–barnase appear in the Binder Gauntlet back-test, and why has it no Protenix value?**

It serves as a scale control on a different target. Elsewhere in the back-test of Anthropic's Binder Gauntlet skill, barstar is a negative against PD-L1. Paired with its own partner barnase (PDB 1BRS), it scored 0.89 in ipSAE, the screen's interface confidence score, on both ESMFold2 configurations. No alignment exists for barnase, so the full ESMFold2 configuration, which otherwise uses the target's alignment, ran in single-sequence mode for this pair. Protenix was not run on it for the same reason, and the pair therefore has no three-program mean either.